**Q: How do I cancel a long task partway through and give Claude a different one, using the Python Agent SDK?**

Use `ClaudeSDKClient`, since the standalone `query()` function doesn't support interrupts. The order matters. Start the task with `await client.query(...)`, then call `await client.interrupt()`. Next, drain the interrupted task's messages, including its `ResultMessage`, with a `receive_response()` loop. Only after that should you send the new query and read its answer with a second loop.

```python
import asyncio
from claude_agent_sdk import ClaudeSDKClient, ClaudeAgentOptions


async def main():
    options = ClaudeAgentOptions(allowed_tools=["Bash"], permission_mode="acceptEdits")
    async with ClaudeSDKClient(options=options) as client:
        await client.query("Count from 1 to 100 slowly, using the bash sleep command")
        await asyncio.sleep(2)
        await client.interrupt()

        async for message in client.receive_response():  # drain
            print(message)

        await client.query("Just say hello instead")
        async for message in client.receive_response():  # new answer
            print(message)


asyncio.run(main())
```

The drain is required because `interrupt()` leaves the message buffer intact.